# Design note: setting up a Claude project for a product manual

**Goal.** A support team wants its manual and related notes available to Claude in every conversation about one product. The material goes into the Files section of a Claude project, which keeps files as a persistent reference across conversations.

**Size.** Each project file may be at most 30MB. The number of files is unlimited, so the real constraint is volume: the total content has to fit within Claude's context window, the amount of material that Claude can work with at once. Extra token limits may also apply, depending on how long the extracted content is. The team uploads the current manual and leaves out obsolete editions.

**Format.** Claude extracts only text from project files, except in the case of multimodal PDFs, meaning PDFs whose visual elements are processed along with their text. Release notes and FAQs are plain prose and lose nothing as TXT or DOCX files. The illustrated setup guide is uploaded as a short PDF.

**Page references.** The manual's front matter shifts its numbering, so the page printed as 5 appears as page 11 in a PDF viewer. Team members cite the viewer's number when they ask Claude about a page, and they ignore the printed one.

**Customer screenshots.** These are attached to individual chats as they arrive. The team asks for images of 1000x1000 pixels or larger, the size recommended for best results, and avoids small or low-resolution captures where it can.